**Q: If I upload my own spreadsheet of competitor figures to the competitive-analysis skill, my numbers are supposed to land on the slides untouched, right?**

A: Right. When a user supplies an Excel or CSV file of competitor data, the `competitive-analysis` skill in Anthropic's anthropics/financial-services repository instructs Claude to use the values exactly as given, with no recalculating and no re-rounding. The skill calls this source-file fidelity. One step comes before any numbers are pulled: Claude is told to confirm with you which columns map to which metrics. So expect a question about your column headings during the scoping phase, and after that the figures should match your file.